**Q: In the commerce-agents design, who holds the credentials for my order and catalog systems, and what keeps a multi-step flow from running out of order?**

The design that the commerce-builder command `/scaffold-commerce-agent` describes puts both on the server side. A backend credential is either a service credential or a user token that your gateway exchanges. The host resolves it from the session, and the backend attaches it server-side.

For a flow with a fixed step order, such as verify, then credit check, then submit, the backend keeps the state and refuses a call that arrives out of order. The interview also records whether a principal (the caller's identity) can be a guest. A guest who signs in starts a new session.